The handoff ticket for a bike-share support bot has one empty field left: "What the city operator needs to know." The operator's own bucket is connected and its dedicated workspace exists.

For a customer who holds their bucket under Enterprise Frontier Safeguards (EFS), the bot's developer should pass along four points:

1. Anthropic sends no notice of a Safety Case, and the developer can't answer one. The operator sets up alerts for new files and replies with a response file, placed in the customer's own folders on Google Cloud Storage.
2. New objects can be slow to show up in the bucket.
3. A Safety Case has a 7-day response period, and the operator must tell the developer before it ends if more time is needed.
4. On Claude Platform, the operator's Transcripts exclude the developer's system prompt, tool definitions, MCP server definitions, and output schemas.